**My custom tool ran. How do I return its output to the agent session?**

*I've used tools elsewhere, but I can't work out the event name here. Is it just another user message?*

It has its own event type. Claude Managed Agents (beta) receives a custom tool's output as a `user.custom_tool_result` event:

```json
{
  "type": "user.custom_tool_result",
  "custom_tool_use_id": "sevt_abc123",
  "content": [{ "type": "text", "text": "Result data" }],
  "is_error": false
}
```

Three fields carry the result. `custom_tool_use_id` identifies the tool use being answered, `content` holds the result data, and `is_error` is a boolean error flag, `false` in this example. The ID field name includes the `custom_` prefix, just as the event type does.